A permissions problem on the main checkout's `.git`, or git's `dubious ownership` refusal there, can make Claude Code reject a worktree (an isolated git checkout) even though the worktree's own metadata isn't at fault. Fix the main checkout and try again. Keep the worktree, and disregard the closing suggestion to recreate it, because that advice is not valid for this case. It shows up as a refusal saying `has git metadata that could not be resolved` or `the protected checkout <path> has a .git entry that could not be examined`.